An integration engineer at a publishing house notices that she has written the same logic three times: look up an author, reshape the record, and take a different path depending on the contract type. She wants to define it once and call it from each place that needs it.

Celigo tool resources are designed for that. They are reusable building blocks that encapsulate lookups, imports, transforms, and branching behind input/output contracts, so a caller deals with defined inputs and outputs rather than the internal steps. Celigo tools can be called from flows, APIs, AI agents, and MCP servers, among others. The Celigo plugin in the Claude marketplace offers the `building-tools` skill for building these resources, and her lookup, transform and branch are all steps that a tool can hold.